Cost estimates for a new chat-style coding panel at a digital-signage vendor were copied from an existing overnight job. That job hands Claude Sonnet 5 one ticket and collects a finished patch in the morning. In the panel, customers will talk back and forth with the model while editing layouts.

These are two different kinds of agent. The overnight job is autonomous and asynchronous, with a single user turn. The panel is interactive and synchronous, with multiple user turns. On Claude Sonnet 5, token usage and behavior can differ between the two, so figures from the first are not a safe stand-in for the second and the panel deserves its own measurements. To maximize performance and token efficiency in the panel, the guidance is `high` or `xhigh` effort, autonomous features such as an auto mode, and fewer required human interactions.